Only two main things change when a Messages API request is pointed at Google's own Claude service: the place where the model is named moves to the endpoint URL, and a cURL call sends `anthropic_version` in the body instead of a header. Everything else stays nearly identical. The service in question is operated by Google as a part of Agent Platform on Google Cloud. Of the two Google Cloud offerings for Claude, this is the one called Claude Models on Google Cloud (Google managed).